**Citations and JSON outputs can't be combined on the Claude API, so web search plus `output_config.format` must fail with a 400 too, right?**

No, that request goes through. The 400 error comes from enabling citations together with `output_config.format`, the field that holds the schema for JSON outputs. When you use web search with JSON outputs, the call succeeds, but the JSON you get back carries no citations.

Take care when you read the result. With server tools such as web search, take the JSON from the last `text` block, because an earlier block can hold JSON or text that Claude wrote around the tool call. The Python and TypeScript parse helpers read the first `text` block, so call `client.messages.create()` for these requests.